**Saying whose request this is**

Tomás runs the backend of a recipe-planning service. Some calls to the Claude API happen live in chat, others run overnight in batches, and a few only count tokens. He has been tracking which subscriber caused each call in a spreadsheet, and he wants the requests themselves to identify the subscriber.

A user profile fits. In the Claude API, a user profile is a record of an entity that a platform serves through the API, such as an end-user of the platform's product or a company the platform resells Claude access to. Tomás creates one with `POST /v1/user_profiles` and takes its `id`. A Messages, Message Batches or token counting request can then send that `id` in a header, which attributes the request to that entity:

```http
anthropic-user-profile-id: uprof_...
```